**Q: How do I retire a service account in my organization through the Claude API? I have its ID.**

Archive it. The Claude API's Archive Service Account endpoint takes a POST request:

```
POST /v1/organizations/service_accounts/{service_account_id}/archive
```

The one path parameter, `service_account_id`, is a string holding the ID of the service account to archive, for example `svac_01SDCCSbTxrXDpWc1phhtcfK`. A service account is a named non-human identity within your organization.

Two conditions apply. The call needs an OAuth access token with the `org:admin` scope, and Admin API keys are not accepted. The request is also rejected with HTTP 400 if any live (non-archived) federation rule still targets that service account, so archive those rules or change their target to another service account first.